The "Minimal Reliability Policy" in the Zoom plugin's WebSockets runbook sets three rules for a Zoom WebSockets service. Backoff, the wait between reconnect attempts, is exponential with jitter, meaning random variation in the delay. Retries are capped, and an alert is raised after sustained failures. Each environment has only one active consumer per subscription stream. The Zoom plugin is a partner-built Claude plugin in the anthropics/knowledge-work-plugins GitHub repository.